**procedure-coding and its sibling icd10-cm**

The `procedure-coding` skill in Anthropic's Claude for Healthcare plugin is described in its README as a sibling to the `icd10-cm` skill. The two divide medical coding between them. `procedure-coding` assigns procedure codes, meaning CPT and HCPCS Level II codes, from encounter documentation. `icd10-cm` handles the diagnosis side, turning clinical notes into ICD-10-CM diagnosis codes. Both ship in the same experimental plugin in the anthropics/healthcare repository.